A shared rule holds that an error event in a stream never gets the class for a status. The `CLAUDE.md` of anthropic-sdk-rust says that Anthropic's Rust SDK has its own rule in place of that one. Under it, the `kind()` of the error follows the code or type of the event, while `status()` is not available on it. The type that represents such a stream error in the `anthropic` crate is `ErrorEvent`.